A pilot that immediately became the onboarding of a whole product management org is how Claude Cowork reached HubSpot's product managers (PMs), according to the executive who described it. The speed with which the tool clicked for PMs was the biggest surprise of the rollout for that leader, Kolin Koehl, HubSpot's Sr. Director of Product Management and GM of Service Hub. Koehl gave this account in a Q&A that Anthropic published about how HubSpot teams use Cowork, its tool for agentic, non-technical knowledge work.